Confirming that an organization's Claude Code settings are in effect on a member's computer, or that a hook executed, takes a separate check in a Claude Desktop third-party (Desktop 3P) deployment. Usage analytics can't answer either question. Delivery of the settings to Claude Code is all that is established by a settings download recorded on the **Desktop usage** page.